**Lifecycle hooks vs. Claude Code hooks: same thing?**

They are distinct features, and the difference is where they run. Claude Code hooks run inside the session. Lifecycle hooks belong to self-hosted environments, a public beta on Team and Enterprise plans that runs Claude Code cloud sessions on your own infrastructure, and they run on the runner, around the session.

A lifecycle hook is an executable file in the directory you give the runner with `--hooks-dir <path>` or `SELF_HOSTED_RUNNER_HOOKS_DIR`, and it replaces a stage of the runner's per-session pipeline. Swapping the runner's built-in clone for your own script, for example, is a job for the `checkout` lifecycle hook rather than a Claude Code hook.